**The gap between updating tools and seeing the close**

Nothing may appear to happen right after you change the agent's tools in a Claude Managed Agents (beta) session with async tools. A call that waits on you on the primary thread can remain unclosed until the thread runs again, for instance once you send a `user.message`, and a confirmation in that interval won't let it through. When the close does come, the call's script gets an error and keeps working, which can put the session in `running` though you sent no event. This is the behavior for removing the tool of a waiting call.